**Which credential do I need to script customer-owned storage on Google Cloud Storage?**

*I'm new to the Admin API. I want to script connecting our Cloud Storage bucket for Enterprise Frontier Safeguards instead of clicking through every step. What do I log in with?*

Use an access token that carries the `org:admin` scope, and use it on every Admin API request in the setup. The token alone isn't the whole requirement: the account it belongs to must also have the admin role. Check both before you run your script.

This applies to Enterprise Frontier Safeguards (EFS), which is in beta, when you set up customer-owned storage, the feature that keeps a workspace's Sealed Safety Data in a bucket in your own cloud account. The credential rule is identical for cURL, the `ant` CLI and the Anthropic SDKs.